Jorge runs IT for an architecture firm that doesn't use Git, so he zipped up the firm's brand files and put them on a web server. The brand never became available to the architects. Searching `main.log` in the app's logs folder, he finds the plugin's name next to the word `unverified`.

His archive is a design system plugin for Claude Desktop on third-party (3P), the way an organization shares brand templates that Claude follows in designs and slides. The word `unverified` calls for one fix: add the `sha256` of the plugin's archive in marketplace.json.

Where the files are hosted also matters. A web-served marketplace for design systems belongs on the inference gateway or bootstrap server. Another web server works in Claude Desktop 6.6395.0 or later, provided Jorge sets both `manifestSha256` in the marketplace's entry and `sha256` for the archive.